**Q: Rakuten release cadence with agents: before and after?**

Major releases went from once a quarter to every two weeks. The figure comes from Yusuke Kaji, General Manager of AI for Business at Rakuten, speaking with Anthropic about Claude Managed Agents, and he gave it for the products managed by one person, product manager Shoko Sakamoto. Using agents, she oversaw a major release every two weeks where it used to take a quarter. Kaji said she scaled her products "at a speed we have never seen," and that she did so while ensuring the growth was financially sustainable.